Seventeen is the largest number of advisors any executor supports in the Claude API's advisor tool (beta), a feature that lets the working executor model request guidance from an advisor model. The set has six Mythos and Fable models (5.2, 5.1, 5), six Opus models (5.6, 5.5, 5, 4.8, 4.7, 4.6), four Sonnet models (5.6, 5.5, 5, 4.6) and Haiku 5.5. Two executors get this full set: Claude Haiku 4.5 and Claude Sonnet 4.6 (`claude-sonnet-4-6`).